**Collecting `query` messages instead of printing them live**

A `query` loop in the Claude Agent SDK does not have to print anything while it runs. If live output isn't needed, the loop can collect each message, and the program reads them after the loop ends. This applies to both the Python and TypeScript SDKs. A Python version, placed inside an async function:

```python
messages = []
async for message in query(
    prompt="Review utils.py for bugs that would cause crashes. Fix any issues you find.",
    options=ClaudeAgentOptions(allowed_tools=["Read", "Glob"], permission_mode="acceptEdits"),
):
    messages.append(message)
```